**Recording a call, email or meeting in a CRM (Small Business plugin)**

A meeting recorded in Salesforce by a skill from Anthropic's Small Business plugin becomes an `Event`, while a call or an email becomes a `Task`. Either one points to the contact through `WhoId` and to the opportunity through `WhatId`. With Zoho CRM, the skill's options are a Note or a record in `Calls` / `Tasks`, and with HubSpot the entry is a note placed on the contact timeline. The plugin's `crm-of-record.md` lists these forms under "Activity logging" in its CRM field mapping.